A web developer who spent his days checking new site features heard in August 2025 that Anthropic wanted early testers for a browser assistant, and he wondered whether he was the kind of person it had in mind. The program was the Claude in Chrome pilot, in which a Chrome extension let users instruct Claude to act in the browser for them. Anthropic stated two conditions for the trusted testers it sought. They had to be comfortable with Claude taking actions in Chrome on their behalf, and they could not have setups that were safety-critical or otherwise sensitive. Anthropic had acknowledged that some vulnerabilities remained to be fixed before general availability, notably prompt injection, where attackers hide instructions in websites, emails, or documents to trick an AI.